Modified system files, leaked information and downloaded malware are three harms that a prompt-injected Claude could cause, and Anthropic addresses them with two boundaries. Limiting Claude to specific directories (filesystem isolation) helps protect sensitive system files from change. Limiting Claude's connections to approved servers (network isolation) stops it from sending sensitive information out or pulling malware in. These two boundaries, built on features of the operating system, form the basis of sandboxing in Claude Code as Anthropic described it in October 2025.